A product team tried one of Claude's reply styles in their Slack channel for a month. Now their engineer, Aiko, wants to undo it and assumes sending an empty value will wipe the choice.

It will not. The schema of the `anthropic_beta_claude_tag_slack_workspace` resource in the Anthropic Terraform provider says that a Claude Tag `reply_mode`, the setting for how Claude takes part in a channel, can be changed once stored but never cleared. Null never clears it. Sent to a channel that stores no mode, null changes nothing. Sent to a channel that does store one, such as Aiko's channel with `always_awake`, null is refused.

To get Claude's default behavior back, a caller sends `automatic`. Aiko therefore changes the channel's stored mode from `always_awake` to `automatic`. The other two modes a channel can hold are `mention_only` and `thread`.